**Decision guide: getting a Claude Slides deck to someone else**

A deck made with Claude Slides, the feature that builds presentations in a conversation with Claude, is closed to other people until you share it. The right way to hand it over depends on the recipient.

**They have a Claude account.** Use Share. You decide who can open the deck and whether each may view, comment or edit. Anyone you invite needs a Claude account. If you're on a Team or Enterprise plan and the person is outside your organization, an owner of your organization decides whether that sharing is allowed.

**They can't open the link.** Use Download and send the file. The formats include these:

| Recipient's need | Download option |
|---|---|
| Watch the deck as you would present it | Web page (.html), which plays in a browser like the full-screen Present mode and keeps slide transitions |
| See one slide | Current slide as an image (.png) |
| Open it in PowerPoint with the deck's fonts | PowerPoint, current fonts |
| Open it in PowerPoint on a computer that may lack those fonts | PowerPoint, basic fonts, which swaps your fonts for ones every computer has |

**They work in Google Slides.** This route requires that you've connected Google Drive to Claude. Open Share, choose Export, and pick Google Slides under Send to. An editable copy lands in your Google Drive.